**Q: My TypeScript code switches over stop reasons, and a reviewer says I'm missing one about the context window. What's it called?**

The value is `model_context_window_exceeded`. A stop reason reports why a response ended, and this one was added to the Anthropic TypeScript SDK in version 0.114.0, released on 2026-07-23. It was the only feature listed for that release.

If you wrote your switch statement against 0.113.0 (2026-07-22) or an earlier version, the SDK had not yet added the value, which would explain the gap your reviewer spotted. Move to 0.114.0 or later and add a case with exactly that spelling, in lowercase with underscores.